A university lab keeps its experiment notes in Notion, and a graduate student is building an agent to summarize them each week. He already has an integration token beginning with `ntn_` that fetches pages in his own scripts, so he stores it for the agent, which then can't authenticate.

The cause is a mismatch of token type. In Claude Managed Agents, the agent reaches Notion through its hosted MCP (Model Context Protocol) server at `mcp.notion.com`, with a credential kept in a vault, the store of secrets that Anthropic manages. A Notion `ntn_` integration token authenticates against Notion's REST API, but it will not work as a vault credential for the Notion MCP server. The two use different auth systems. Hosted MCP servers typically require OAuth bearer tokens, so the student should put an OAuth credential for the MCP server in the vault instead.